A recruiter spends most of her day in a web browser, moving between the tools she already knows. She would like an AI's help thinking things through, but she wants it beside her usual work without giving up her routine.

The Cove Sidebar is meant for that arrangement. It is the browser extension from Cove, the company whose main product is a visual workspace for collaborating with AI. According to Cove's customer case study on claude.com, the extension lets users tap into Claude's reasoning ability alongside their existing workflows. It makes use of Claude's large context window, the amount of material the model can take in at once. Cove co-founder and engineering lead Mike Chu counted that large context window, along with prompt caching, among the key differentiators of Claude for Cove.